Yuki covers industrial companies on a research desk. This month she has to get up to speed on an unfamiliar sector, react to a quarterly report, and build a valuation spreadsheet for a new name.

The research and modeling group in Claude for Financial Services (the anthropics/financial-services repository) has three agents, and they line up with her three tasks. The Market Researcher takes a sector or theme and produces an industry overview, a competitive landscape, peer comps (comparable companies) and an ideas shortlist. The Earnings Reviewer starts from the earnings call and filings, moves to a model update, and ends with a note draft. The Model Builder builds DCF (discounted cash flow), LBO (leveraged buyout), 3-statement and comps models live in Excel.

The README says the agents do not make investment recommendations. Yuki reviews each draft and remains responsible for verifying it.